**Custom tools run in my own code, not on Anthropic's side. So an agent in Claude Managed Agents that uses nothing but custom tools would count as HIPAA eligible, right?**

No. Claude Managed Agents is not eligible for HIPAA, and that status applies to all Managed Agents sub-features. Where a tool executes doesn't create an exception. It's true that Claude doesn't run a custom tool itself: it emits a structured request, your application performs the operation, and you return the result to the session. But that session is still part of Managed Agents, which is in beta. The built-in agent toolset (`bash`, `read`, `write`, `edit`, `glob`, `grep`, `web_fetch` and `web_search`) is also "Not eligible", so no choice of tools changes the answer.